**Q: Forcing a tool call on Claude Sonnet 5.6: still possible? Currently on Sonnet 5.**

No. Claude Sonnet 5.6 returns an error for forced tool use, where the request requires the model to call a tool. Replace it with `auto` combined with strict tools.

This migration step applies to Messages API code from six starting models: Claude Sonnet 5, Sonnet 4.6, Sonnet 4.5, Sonnet 4, Haiku 5.5, and Haiku 4.5. Claude Sonnet 5.5 is the one starting model whose migration checklist omits it. Once you adopt strict tools, two further Claude Sonnet 5.6 steps become relevant: handle output that fails your schema, and remove nonstandard keywords from the schemas.